# Fixed versus adjustable across tiers in ELA differentiation

"Invisible modifications" is rule R6 in the English language arts (ELA) reference of `k12-lesson-differentiation`, Anthropic's agent skill for adapting a lesson into below-, at- and above-level tiers. Where pedagogically possible, all tiers share one text, one prompt and one core task, and only the supports differ.

| Should not differ | Can differ |
|---|---|
| The text students read | Scaffolds embedded in the student materials |
| The writing purpose or prompt | Optional teacher-provided supports during conferring |
| The structural challenge the standard targets | The depth of the extension or reflection prompt |
| The topic or context | |

**Reading.** R6 rules out a "below-level version" of the text made by simplifying sentences or cutting length. A text can be truly inaccessible, for example because of a student's language status. That case is flagged in the teacher plan as a separate ELD consideration and is not handled as a standard differentiation tier.

**Writing.** Every tier receives the same prompt by default. The number of required examples or the structural support may vary, but the task must not.

**Within one worksheet.** Changes are also kept invisible from task to task. When a scaffold that appeared in Task 1 is gone in Task 3, no label, aside or comment marks the change. Notes such as "Try it without the frame" or "(No organizer this time)" are excluded, and students meet the task on its own terms.

**Shared by another rule.** Rule R5 adds a common element, the anchor activity, which is a standard-aligned task for early finishers that must not be busywork. It should tie to the lesson's ELA strand, as independent reading or a writer's notebook extension does. It is written for students in `shared.anchor_activity` and printed on all three materials. Describing it only in the plan is a failure.